**The reserved agent name `anthropic.advisor` and its two fields**

`anthropic.advisor` labels advisor consultations in the event streams of Claude Managed Agents (beta). A consultation produces the same thread events as other session threads, with this reserved name attached. On the thread lifecycle events, such as `session.thread_created`, the name is the value of `agent_name`. On the advice delivery it is the value of `from_agent_name`. In the Java and PHP SDKs those fields are `agentName` and `fromAgentName`, and in C# and Go they are `AgentName` and `FromAgentName`.